**Q: Why does the `validate-plugins` action parse my `.mcp.json`? And what happens to plugin folders I edit in a PR?**

Two steps of the `validate-plugins` action in anthropics/claude-plugins-community work on changed folders. Step 40, named cli-local, runs `claude plugin validate` on each in-repo plugin folder that the pull request touched. Step 41, named aux-files, JSON-parses three auxiliary files in those changed folders: `.mcp.json`, `.lsp.json` and `hooks/hooks.json`. The reason for step 41 is that the runtime always probes these files, and a malformed one causes a crash. Your `.mcp.json` is parsed so that broken JSON shows up in CI on the pull request.